**How to Build a Zoom Video SDK Bot and Run It in Docker or WSL**

These instructions come from the `video-sdk/linux` skill in the partner-built Zoom plugin, and they cover a C++ bot on headless Linux such as a Docker container or WSL.

**1. Write the build file.** The skill's template asks for CMake 3.10 and C++14, locates GLib with PkgConfig, and links five items.

```cmake
cmake_minimum_required(VERSION 3.10)
project(ZoomVideoSDKBot)

set(CMAKE_CXX_STANDARD 14)

find_package(PkgConfig REQUIRED)
pkg_check_modules(GLIB REQUIRED glib-2.0)

include_directories(
    ${CMAKE_SOURCE_DIR}/src/include
    ${GLIB_INCLUDE_DIRS}
)

link_directories(${CMAKE_SOURCE_DIR}/src/lib/zoom_video_sdk)

add_executable(${PROJECT_NAME}
    src/main.cpp
    src/ZoomVideoSDKRawDataPipeDelegate.cpp
    src/ZoomVideoSDKVirtualAudioMic.cpp
    src/ZoomVideoSDKVirtualAudioSpeaker.cpp
)

target_link_libraries(${PROJECT_NAME}
    videosdk
    ${GLIB_LIBRARIES}
    pthread
    z
    lzma
)
```

**2. Prepare audio.** On a headless machine, install PulseAudio, start it, and load two virtual devices: a null sink named `virtual_speaker` and a null source named `virtual_mic`. A short configuration file then sets the audio type.

```bash
sudo apt install -y pulseaudio
pulseaudio --start

pactl load-module module-null-sink sink_name=virtual_speaker
pactl load-module module-null-source source_name=virtual_mic

mkdir -p ~/.config
cat > ~/.config/zoomus.conf << EOF
[General]
system.audio.type=default
EOF
```

An alternative to this PulseAudio setup is to use the SDK's `IZoomVideoSDKVirtualAudioSpeaker` and `IZoomVideoSDKVirtualAudioMic` interfaces.

**3. Compile.** Generate the build directory with CMake, move into it, and run `make`.

```bash
cmake -B build
cd build && make
```

**4. Launch.** The bot is started from the `bin` directory, after the SDK library folder has been appended to `LD_LIBRARY_PATH`.

```bash
cd bin
export LD_LIBRARY_PATH=$LD_LIBRARY_PATH:../src/lib/zoom_video_sdk
./ZoomVideoSDKBot
```